**Our team wants to run Claude Managed Agents on our own server. Is there a sign-up form or a toggle I flip somewhere?**

The route is through people: you request access to self-hosted Claude Managed Agents by contacting your Anthropic account team.

Before you do that, check whether your company already has it. If you belong to a Claude Console organization that was already granted access, sign in to the Claude Console at platform.claude.com and switch to that organization. If you were reading Anthropic's documentation page for the self-hosted console at the time, reload it after you switch. When none of your organizations has access yet, the account team is who you ask.